Version identifiers for Agent Skills on the Claude API come in two formats, depending on the Skill's source. An Anthropic Skill, one of the pre-built Skills that Anthropic manages, is versioned by date, for example `20251013`. A custom Skill, one uploaded to your workspace, receives an auto-generated ID for each version, for example `skver_01AbCdEfGhIjKlMnOpQrStUv`. Either value goes in the `version` key of the Skill's entry in the Messages API `container` parameter.